**Moving data with a copy in Claude Desktop on third-party (3P)**

A copy is a way for an administrator to move a user's data to a new device, available on devices that get their configuration from MDM or the Enterprise Admin Console. It moves chats, tasks, and Code sessions, along with projects, project instructions, and memory. It also takes live artifacts (interactive pages), designs and slide decks, and design systems that the user added. Scheduled tasks, skills, plugins, attached files, local MCP server settings, and app preferences move as well.